An error instructing Claude to rewrite its memory index can come back in Claude Code even though the save went through. The cause is size: the index has grown past 200 lines or past 25KB, the limits on how much of it is read at session start. Claude Code takes this measurement after Claude writes to the file. The file being measured is `MEMORY.md`, the index for auto memory, which holds the notes Claude keeps for itself between sessions.